One backend at an online tutoring company handles ordinary Zoom meetings, webinars and lessons built on the Zoom Video SDK. The developer maintaining it is unsure which ID to save for each live stream, since the events don't all carry the same field.

According to the RTMS lifecycle document in the Zoom plugin for Claude, the identifier depends on the product. For RTMS media streams from meetings and webinars, the value to store is `meeting_uuid`. For Video SDK sessions, it is `session_id`. The example covers both cases with one expression and saves the result as `idValue`, next to a `startTime`, in a Map of active sessions keyed by stream ID:

```javascript
activeSessions.set(streamId, {
  startTime: Date.now(),
  idValue: payload.meeting_uuid || payload.session_id
});
```

With this line, the same handler serves all three kinds of stream. The media handshake in the same document sends `idValue` in its `meeting_uuid` field.